**Plan review: "Migrate 500 files with Claude Code"**

*Proposal under review:* run `/batch` for a 500-file migration in Claude Code and have the results verified against each other. The proposal calls `/batch` "a sixth way to coordinate agents" and says nothing about usage.

**Comment 1: the description of `/batch` is wrong.** `/batch` is a skill that has Claude split one large change into 5 to 30 subagents, each isolated in a worktree. A subagent is a delegated worker that does a task in its own context and returns a summary, and a worktree is a separate git checkout. `/batch` is a packaged use of those two features, so it doesn't count as a coordination style of its own.

**Comment 2: the verification requirement points to a dynamic workflow.** A dynamic workflow is a script that runs many subagents and cross-checks their results. The plan lives in the script and doesn't rest on Claude's judgment one turn at a time. Workflows are meant for jobs that outgrow a handful of subagents, need more than a single pass, or need findings verified against each other. A 500-file migration is a typical case, alongside a codebase-wide audit, cross-checked research, and a plan drafted from several angles.

**Comment 3: add a line on usage.** Both options run many subagents, and running several sessions or subagents at once multiplies token usage. The proposal should say so.

**Requested change:** switch to a dynamic workflow if cross-checking stays in scope. If the goal shrinks to one large change split among 5 to 30 isolated subagents, `/batch` matches it.